**Notion as the primary discovery engine in the Brand Voice plugin**

Brand Voice is a Tribe AI plugin for Claude Cowork that turns a company's scattered brand materials into guidelines for AI-generated content. Its discover-brand skill finds those materials, and it carries a reference file, `search-strategies.md`, with platform-specific query patterns and tips. The file covers platforms such as Notion, Atlassian Confluence, Box, Google Drive, Microsoft 365 (SharePoint and OneDrive) and Slack.

Among these, the file ranks Notion as the primary discovery engine and calls it "the most valuable single search endpoint." The reason is federation: Notion AI Search returns results from connected sources, namely Google Drive, SharePoint, OneDrive, Slack, Jira and Teams, so one search covers multiple platforms.

Notion queries fall into three groups:

- **Direct brand searches:** "brand guidelines", "style guide", "brand voice", "tone of voice" and "messaging framework".
- **Sales and marketing content:** "pitch deck", "sales playbook", "email templates", "value proposition" and "competitive positioning".
- **Operational brand content:** "brand update", "rebrand", "launch messaging", "press release template" and "social media guidelines".

Several tips supplement those queries. Searching for the company name plus "brand" finds guidelines specific to that company. Databases titled "Brand Assets", "Marketing Resources" or "Content Library" should be checked, and so should pages tagged "brand", "marketing" or "style".